A library that wraps the Claude Agent SDK for Python and accepts an effort setting can annotate that parameter with an SDK type instead of listing the strings itself. Version 0.2.82 made this possible by publishing an alias that covered five values, `"low"`, `"medium"`, `"high"`, `"max"` and `"xhigh"`. The alias is imported from the package root under the name `EffortLevel`.

```python
from claude_agent_sdk import EffortLevel

def describe(effort: EffortLevel) -> str:
    return f"effort={effort}"
```